**Q: Experienced with single-run agents, but this Claude migration agent will stop and restart across many sessions. What should I design for?**

Design for the restart. An agent built on the Claude API that spans multiple sessions benefits from state artifacts, meaning the records of its work that it carries from one session to the next, shaped so that context recovery is fast when a new session begins.

For a concrete approach, follow the memory tool's multisession pattern, which walks through how to do this. Anthropic's engineering article [Effective harnesses for long-running agents](https://www.anthropic.com/engineering/effective-harnesses-for-long-running-agents) is related reading on the same problem.